A supplier answering this kind of RFQ (request for quote) must list exclusions instead of implying them, give a separate unit price for each quantity, and price tooling on its own. The bid also has to state tooling ownership, minimum order quantity, currency, validity period, and lead time divided into first article and production. Together with a response due date, this mandated bid structure is what the `supplier-quote-request` skill in Anthropic's Claude for Manufacturing plugin specifies in Step 6.